**URL encoding and the `q` length limit in `claude://` links**

Parameter values in Claude Desktop's `claude://` deep links, which open the app on macOS, Windows, and Linux, must all be URL-encoded. A space is written `%20` and a slash is written `%2F`, so the path `/Users/me/repo` becomes `%2FUsers%2Fme%2Frepo`. The `q` parameter, which carries the prompt text to prefill, also has a length limit: its text is truncated to roughly 14,000 characters.

```
claude://code/new?q=Fix%20the%20failing%20test&folder=%2FUsers%2Fme%2Frepo
```

Both values above are encoded, the prompt in `q` and the absolute path in `folder`.